# Interview prep: edge cases in Compliance API access

These questions suit a candidate who will maintain an integration with the Claude Compliance API.

**Can a request with no API key return a 401?**
Yes. Reading a flagged message with an access token needs no key. If the token is invalid, expired or revoked, that read returns 401, and the token is the credential to examine.

**A valid Console Admin API key gets 403 when it requests Safety Cases. What do you check?**
Its creation time. On the Safety Cases API, the Console Admin API key (`sk-ant-admin01-...`) has to be created while that API is available to the organization, and an earlier key gets a 403. A strong answer adds that this diagnosis is for Safety Cases requests. A 403 on a flagged message can have other causes and different messages.

**Where else does creation time affect an Admin API key?**
On the Activity Feed, `GET /v1/compliance/activities`. A key created while the Compliance API was enabled for the organization can read it. A key created while the API was not enabled lacks the `read:compliance_activities` scope.

**Would a freshly created Console Admin API key read organization metadata?**
No. A key made on the Admin keys page in the Claude Console can't hold `read:compliance_org_data`, whenever it was created.

**Is every 403 a missing scope?**
No. Deleting a project or a file on a project in the new projects experience can return a 403 because organization settings refuse the delete. That response usually includes an error code, so the candidate should inspect the error body before assuming the key needs replacing.